"Prompting best practices" is where Anthropic publishes model-specific tuning guidance for Claude's latest models. The page is located at https://platform.claude.com/docs/en/build-with-claude/prompt-engineering/claude-prompting-best-practices. Model-specific here means advice on tuning prompts for particular Claude models, as distinct from general prompt engineering craft. Anyone adjusting a prompt for one of the newest Claude models is directed to start with this page.